**Value forms for `filter[]` on Get Plugin Usage**

In `filter[]` on the Claude API endpoint `GET /v1/organizations/analytics/plugins`, each dimension has its own value form. `plugin_name` matches case-insensitively. `user_id` takes a tagged user id (`user_...`), as emitted in responses. `rbac_group_id` takes either the tagged id (`rbac_group_...`, as emitted in responses and by the spend-limits API) or a bare group UUID. The group filter uses time-of-usage attribution: it matches users who held the group at any point during each covered UTC day.

```
filter[]=rbac_group_id:{id}
```